An internal operations tool shows an engineer each shell command that the agent wants to run and waits for a click on Approve. The engineer goes for coffee, assuming that the shell will be just as she left it when she returns to approve a cleanup command.

That assumption fails with async tools in Claude Managed Agents (beta, header `managed-agents-2026-04-01`), the setting that lets the agent keep working while tool calls are open. A call needs confirmation when its `evaluated_permission` is `ask`, and the client answers with a `user.tool_confirmation` event. A call that waits on the client doesn't stop the agent's other work.

A client that confirms `bash` calls should therefore expect the shell's state to change while the call waits. The operations tool can tell its reviewers so, because the state that the engineer saw when the request arrived may differ from the state at approval.